Picture one Claude Platform workspace that calls both Claude Opus 5.6, which requires 30-day data retention unless the organization qualifies for Zero Data Retention (ZDR), and another model with no retention requirement. If the workspace is set up for ZDR with a customer-owned bucket, calls to the second model are included along with calls to the first. Having no retention requirement doesn't exempt a model. The reason is that Enterprise Frontier Safeguards (EFS), currently in beta for eligible organizations, applies to every request to every model in a workspace once it takes effect there.